**Could someone show a minimal Python example that ends all of a Claude Enterprise member's logins, and tell me what I get back?**

The method lives under `client.beta` because the Admin API's sign-out endpoint is in beta. Set `ANTHROPIC_API_KEY` to an Enterprise Admin API key with `write:members`, and pass the `id` that the member list returns:

```python
import anthropic

client = anthropic.Anthropic()

user = client.beta.organization.users.sign_out("user_01AbCdEfGhIjKlMnOpQrSt")

print(f"id: {user.id}")
```

On success the status is 200 and the body is the member's `user` object, with fields such as `email`, `name`, `role` and `added_at` unchanged. The SDK sends the required beta header. The sign-out covers the person's whole Claude account, including other organizations and an individual plan, and they can sign back in right away.